**Two Routes to Live Text: Zoom's Transcript Compared with External Speech-to-Text**

For real-time transcription, the Zoom plugin's AI Integration guide (in the partner-built folder of Anthropic's knowledge-work-plugins repository) presents two options. Both depend on RTMS, which gives real-time access to meeting media, but they listen to different streams.

**Option 1: Zoom's built-in transcript.** The application subscribes to transcript events and receives text that Zoom has already produced. Each event holds `text`, `speaker_id` and `is_final`, and the example keeps a segment, filed by speaker, only if it is final.

```javascript
rtmsClient.on('transcript', (data) => {
  const { text, speaker_id, is_final } = data;
  if (is_final) {
    transcriptStore.append(speaker_id, text);
  }
});
```

**Option 2: an external speech-to-text (STT) service.** Here the application subscribes to audio and passes it to a service such as Whisper or Deepgram. The example uses Deepgram: it opens a live transcriber with punctuation on, interim results on and the language set to `en-US`, sends every audio chunk to it, and reads the text from the first alternative when `transcriptReceived` fires.

```javascript
const deepgram = new Deepgram(DEEPGRAM_KEY);
const transcriber = deepgram.transcription.live({
  punctuate: true,
  interim_results: true,
  language: 'en-US'
});

rtmsClient.on('audio', (audioChunk) => {
  transcriber.send(audioChunk);
});

transcriber.on('transcriptReceived', (data) => {
  const transcript = data.channel.alternatives[0].transcript;
  processTranscript(transcript);
});
```

**Latency.** Live captions have the tightest target in the guide, under 500ms, and its recommendation for them is streaming STT such as Deepgram or AssemblyAI. Sentiment analysis has a looser target of under 2 seconds, with batching every 10-15 seconds recommended.